# Anti-pattern catalog: three placements that raise a Claude API bill

Each entry puts a reasonable thing in a costly position. Prompt caching lets a request read a previously cached prefix, and compaction at a token threshold summarizes a long conversation once its prompt reaches a trigger.

## Status text ahead of the cached prefix
**Pattern:** a fresh status line at the front of the system prompt.
**Measured:** on August 18, 2026, Anthropic's 20-issue triage job on Claude Sonnet 5 (5-minute cache) read nothing from the cache with 25 tokens placed there. A run averaged $4.24 USD, more than with caching off.
**Instead:** append the line to the newest user turn, after the last cache breakpoint. That placement averaged $0.59 USD.

## Cache-breaking edits at an arbitrary request
**Pattern:** switching effort and adding a tool whenever convenient.
**Measured:** in Anthropic's August 2026 triage-agent test on Claude Sonnet 5, cache reads were 85% of prompt tokens with the edits mid-session and 86% with them on the request that triggered compaction.
**Instead:** the first request after compaction gave 91%, equal to making no changes. One caution: on November 9, 2026, adding a tool after a compaction returned a 400 error on Claude Opus 5.5 and Claude Fable 5.2 with adaptive thinking and `prefix_mismatch_behavior` set to `"error"`.

## A trigger right at a price boundary
**Pattern:** a trigger just under 100,000 tokens on Claude Haiku 5.5, where larger prompts get long context prices.
**Measured:** on October 21, 2026, with 10,000-token user turns, summaries were written from the prompt that had reached the trigger plus 44 tokens, up to 7,269 tokens over it.
**Instead:** leave headroom below the boundary.